The lbo-model skill in Anthropic's anthropics/financial-services repository prescribes Python/openpyxl when Claude generates a standalone .xlsx file for an LBO (Leveraged Buyout) model and there is no live Excel session. Cells receive formula strings, as in this example:

```python
ws["D20"] = "=B5*B6"
```

After writing the formulas, Claude is told to run `recalc.py` before delivering the file. This path differs from working inside Excel through Office JS, where the skill requires no separate recalc step.